**How to send a user text message to a Claude Managed Agents session in Go**

A session is a run of a Managed Agents agent, and your program talks to it by sending events. These steps use the Go SDK's beta namespace `client.Beta.Sessions` and assume that `client`, `ctx` and `session` already exist.

1. Open the event stream, a server-sent events (SSE) connection. Do this before anything is sent, since the stream carries only events that happen after it has opened.

```go
stream := client.Beta.Sessions.Events.StreamEvents(ctx, session.ID, anthropic.BetaSessionEventStreamParams{})
defer stream.Close()
```

2. Build the message from the inside out. The text goes into a `BetaManagedAgentsTextBlockParam`, which is set as `OfText` on a content item. The content slice goes into `BetaManagedAgentsUserMessageEventParams`, which is set as `OfUserMessage` on the event.

3. Pass the event to `client.Beta.Sessions.Events.Send` with the session ID. The `Events` field is a slice of type `[]anthropic.BetaManagedAgentsEventParamsUnion`, so even one message is wrapped in a slice.

```go
_, err = client.Beta.Sessions.Events.Send(ctx, session.ID, anthropic.BetaSessionEventSendParams{
    Events: []anthropic.BetaManagedAgentsEventParamsUnion{{
        OfUserMessage: &anthropic.BetaManagedAgentsUserMessageEventParams{
            Content: []anthropic.BetaManagedAgentsUserMessageEventParamsContentUnion{{
                OfText: &anthropic.BetaManagedAgentsTextBlockParam{
                    Text: "Review the auth module",
                },
            }},
        },
    }},
})
if err != nil {
    panic(err)
}
```

4. Read what the session emits by looping over `stream.Next()` and calling `stream.Current()` for each event.

Note that `Text` takes a plain Go string, while `OfText` and `OfUserMessage` take pointers to their structs.